Three Go microservices at Kofi's company pin three different client versions, and he must tell each team the oldest version that knows the Claude model it wants. The release history of the Anthropic Go SDK (anthropic-sdk-go) settles it.

- `claude-opus-4-7` (Claude Opus 4.7) arrived in 1.37.0 on 2026-04-16, along with token budgets and `user_profiles`.
- `claude-opus-4-8` (Claude Opus 4.8) arrived in 1.46.0 on 2026-05-28, along with mid-conversation system blocks and `usage.output_tokens_details`.
- `claude-sonnet-5` (Claude Sonnet 5) arrived in 1.54.0 on 2026-06-30.

The team that reads `usage.output_tokens_details` for its reports therefore needs at least 1.46.0, and the team adopting `claude-sonnet-5` needs at least 1.54.0. Pinning all three services to 1.54.0 or later covers every item in the list.